Shell history and the repositories under your home directory are optional inputs when Claude Code drafts auto mode's trusted-infrastructure entries. From shell history, the scan picks up the first word of every command. From the home-directory repositories, it picks up their names and remote hosts. Claude Code presents both choices, together with a question about how you use the project, ahead of any scanning. You meet these prompts when you run `/auto-mode-setup`, the command that generates `autoMode.environment` entries.